**Claude Tag before and after August 13, 2026: a comparison**

Claude Tag puts Claude in a Slack channel. Anthropic's update of August 13, 2026 changed how it decides to act when nobody has tagged it, and how quickly it acknowledges a request.

| | Before the update | After the update |
|---|---|---|
| What decides whether to act | A lightweight classifier | Claude itself; the classifier was removed |
| What is read | Each new message on its own | All messages in the channel |
| Basis for the decision | One yes-or-no call, without the wider channel context | Channel context, Claude's memory and users' standing instructions |
| Start of a request | Silent while starting up | Acknowledgement in seconds |

Anthropic illustrated the difference with two engineers chasing the same bug from opposite ends. One has a theory, the other has the evidence, and neither message asks for anything. The old classifier judged each message separately and did nothing, twice. After the update, Claude reads the two messages together, opens a thread with the investigation already running, and pulls both engineers in with no @-mention. It does this within the permissions, tools and scope the customer has configured.

The speed row has a limit that Anthropic stated directly. The work itself takes as long as it always did. What disappeared is the silent first minute in which a user couldn't tell whether Claude had heard the request.